Getting a Claude Managed Agents session running from Java takes two steps, and their order is fixed because a session needs an agent that already exists. You begin by defining the agent, an object that is versioned and can be reused across sessions. Then you open a session that points at it. In the Java SDK's beta API, step one is `client.beta().agents().create`, and step two is `client.beta().sessions().create`.

```java
// agentParams is an AgentCreateParams, built beforehand
var agent = client.beta().agents().create(agentParams);

// environment was created earlier
var session = client.beta().sessions().create(SessionCreateParams.builder()
    .agent(agent.id())
    .environmentId(environment.id())
    .title("Quickstart session")
    .build());
```